Sofia's startup runs an agent that answers customer questions. It seemed accurate at launch, but she cannot tell whether it still is, or whether switching to a newer model would help.

What she needs is an evaluation "golden set." Anthropic's "The Claude Code guide for startups" (Michael Segner, August 20, 2026) defines it as a group of verified question-answer pairs that a team uses to verify an agent's accuracy. Because the answers are already verified, the agent's output can be checked against them.

The guide recommends that every startup maintain multiple sets of evals, or evaluations, for its key use cases and update them regularly. It gives two purposes, which match Sofia's two worries: preventing drift and evaluating future models. The recommendation is drawn from Cainex, a medical coding startup that runs each candidate change across a golden set plus random samples before anything ships.